After a cooking demonstration, a bakery owner has a batch of short clips that still need work. The framing misses her hands in some shots, there is no text on screen, and one take includes a swear word when a tray slipped. She also wants bread clips kept apart from pastry clips. The OpusClip plugin for Claude covers each of these jobs. It lets users refine edits in three ways named on its marketplace listing: reframe, auto-captions, and censoring sensitive moments. She can reframe the shots, add automatic captions, and censor the moment with the tray. For the sorting, OpusClip organizes clips into collections, which are groups of clips, so she can place the bread clips in one and the pastry clips in another.